**Any per-request identifier on responses from Anthropic managed Claude on Google Cloud? Header name?**

The header is `request-id`. Successful responses from Claude Models on Google Cloud (Anthropic managed), the Claude API that Anthropic runs and that you reach through your Google Cloud project, carry it.

If you want the identifier in your own application logs, read the `request-id` value from the response headers and store it next to your record of the call. The statement applies to successful responses, so code that also handles failed calls should allow for the header being absent.